`messages.{i}: output_config.effort '{level}' differs from the '{current}' in effect before it` opens a Claude API 400 `invalid_request_error`. The rest of the text reads `effort cannot change when thinking is disabled on this model. Use effort '{current}', or enable thinking.` The cause is a per-message effort change that sets another level while thinking is off, whether through `"disabled"` or `"between_tools"`. Either of two repairs works. Delete the per-message change so that one level holds throughout, or move the request to adaptive thinking:

```json
{
  "thinking": {"type": "adaptive"}
}
```